Fifteen minutes remained the default time to live (TTL) for the WebFetch session URL cache in Claude Code 2.1.233, but that release of August 14, 2026 made the duration configurable. A user who wants cached URLs kept for a different length of time sets the environment variable `CLAUDE_CODE_WEBFETCH_CACHE_TTL_MS`.